**Q: Moving from the Messages API to Claude Managed Agents. Do features like effort keep their Legacy ZDR and HIPAA eligibility after the move?**

They don't. Anthropic's platform features eligibility table lists features related to both the Messages API and Claude Managed Agents, but its ratings describe the Messages API only. Effort's "Yes" for ZDR and HIPAA refers to `/v1/messages` with `effort`.

In Claude Managed Agents, no feature is eligible for Legacy ZDR (legacy zero data retention) or for HIPAA readiness. There is one exception: self-hosted Managed Agents under Legacy ZDR. That exception doesn't extend to HIPAA readiness. For the details on Managed Agents itself, look at the Claude Managed Agents row in the Managed Agents features table.